**Required fields of `AgentDefinition` (Claude Agent SDK)**

`AgentDefinition` describes a subagent, a separate agent instance that the main agent can spawn for a focused subtask. Only two of its fields are mandatory, and both are strings. `description` explains in natural language when the agent should be used. `prompt` is the agent's system prompt, which sets its role and behavior. Every other field, such as `tools` or `model`, can be left out.

```python
from claude_agent_sdk import AgentDefinition

reviewer = AgentDefinition(
    description="Expert code review specialist. Use for quality, security, and maintainability reviews.",
    prompt="You are a code review specialist.",
)
```